**Minutes: scoping meeting for automated project tagging**

*Topic:* adopting project tags, the Claude Enterprise beta feature that labels claude.ai projects so that usage and cost reports group by label.

**1. Manual or automated.** Operations said the project count is now too high for tagging by hand in claude.ai. Accounting added that cost codes are maintained in its own system and that claude.ai should match it. *Decision:* an internal system will set the tags through the Admin API, which suits both situations.

**2. One category or two.** Accounting wants `cost_code` and department heads want `team`. Both can be applied, because a project may have several tags, with one value for each tag key (category). The group checked this against three projects:

- Market analysis: `cost_code` `CC-4410`, `team` `research`
- Contract review: `cost_code` `CC-4410`, `team` `legal`
- Hiring plans: `cost_code` `CC-2075`, `team` `people`

A report by `cost_code` gives two totals. `CC-4410` combines Market analysis with Contract review even though their teams differ, and `CC-2075` covers Hiring plans. *Decision:* use both tag keys.

**3. Requests ruled out of scope.** A manager asked for a spend limit on each member. That belongs to the Spend Limits API. Another attendee assumed that the Claude Tag API was part of this work. It changes Claude's settings in Slack, which are unrelated to project tags. *Decision:* track both requests separately.